**Using `jj` to leave INSERT mode in Claude Code**

Claude Code's vim editor mode can treat a pair of characters such as `jj` as Escape, taking you from INSERT mode to NORMAL mode. The sequence has to be two printable characters, no more and no fewer, and it can't point at anything other than `"<Esc>"`. You define it in `~/.claude/settings.json` under the setting `vimInsertModeRemaps`:

```json
{ "editorMode": "vim", "vimInsertModeRemaps": { "jj": "<Esc>" } }
```